**Tracing a session to AWS roles**

Three teams share one AWS account at Noor's company, and she has been asking in chat who started a particular agent session. As the cloud administrator, she would rather read the answer from data.

Managed Agents sessions on Amazon Bedrock express identity through AWS IAM in the example object returned by the beta Archive Session endpoint. Two separate fields are involved:

```json
"created_by": {
  "arn": "arn:aws:iam::111122223333:role/ExampleRole",
  "role_id": "AROAEXAMPLEID",
  "type": "role_actor"
},
"execution_identity": {
  "role_arn": "arn:aws:iam::111122223333:role/ExampleRole",
  "type": "aws_role"
}
```

`created_by` has type `role_actor` and includes an `arn` and a `role_id`. `execution_identity` has type `aws_role` and includes a `role_arn`. The key names differ, so Noor's script reads `created_by.arn` for the creator and `execution_identity.role_arn` for the execution role. In this example both hold the same role ARN.